Four analysts on a small research team run Claude Desktop older than v5.11492.0, and its Code tab keeps asking them to sign in again within three weeks for their local sessions. Their lead, Nomvula, wants one note that covers every computer.

The way to update Claude Desktop depends on the platform and on how the app is managed:

* **macOS**: select **Claude > Check for Updates…**
* **Windows**: select **Help > Check for Updates…**, or update through the Microsoft Store if the app was installed from there
* **Linux**: update through apt
* **Managed updates**: if the organization turns off auto-updates, ask the administrator for the newer version, here v5.11492.0 or later

Nomvula adds a last line to her note: anyone who still gets the early `Sign in again to continue` card on v5.11492.0 or later should contact support.